**Members working in the wrong organization**

Several consultants at Omar's firm also belong to a client's Claude organization. They used to be made to switch to the firm's organization in the desktop app, and this week that stopped. Omar wants to see what changed.

The control is the "Require this organization in Claude Desktop" setting. It decides whether members who also belong to another organization must switch to this one in Claude Desktop. The Compliance API activity feed (`GET /v1/compliance/activities`) records changes to it as update type `claude_desktop_organization_required` (`ClaudeDesktopOrganizationRequired`), within the `updates` array of a `ClaudeOrganizationSettingsUpdated` activity.

```json
{
  "type": "claude_desktop_organization_required",
  "current_value": null,
  "previous_value": true
}
```

The null here has a definite meaning: the setting is no longer set for the organization, so it is off. Omar should read this entry as the requirement being removed.